The per-pull-request spending limit in Claude's PR Steward ends work on a listed bot's pull request once it is reached. PR Steward stops on that pull request and says so in a comment. Spend can pass the limit before the stop happens. A person with write access can start PR Steward again, and it then has the full limit. The limit is $10 unless `max_usd_per_pr` in `.claude/skills/steward/SKILL.md` sets another amount.